A systems architect oversees repositories written in many languages, from Rust services to Lua scripts. She wants to know which languages have official language support add-ons for Claude Code.

The plugins reference of the claude-automation-recommender skill, in the claude-code-setup plugin of anthropics/claude-plugins-official, lists eleven official language server (LSP) plugins:

| Plugin | Language |
|---|---|
| typescript-lsp | TypeScript/JavaScript |
| pyright-lsp | Python |
| gopls-lsp | Go |
| rust-analyzer-lsp | Rust |
| clangd-lsp | C/C++ |
| jdtls-lsp | Java |
| kotlin-lsp | Kotlin |
| swift-lsp | Swift |
| csharp-lsp | C# |
| php-lsp | PHP |
| lua-lsp | Lua |

Several names differ from the language: Python uses pyright-lsp, Java uses jdtls-lsp, and C/C++ uses clangd-lsp. For her Rust services and Lua scripts she runs:

```bash
/plugin install rust-analyzer-lsp
/plugin install lua-lsp
```